Lena manages the product for a language-exchange platform. A learner has written in asking for a way to start recording group conversations herself, and Lena needs to know whether her team can simply add the button for everyone.

According to the Zoom plugin's recording guide for the Zoom Video SDK for Web, in anthropics/knowledge-work-plugins, only the host or manager can control cloud recording. Regular participants can only consent. In practice, the calls that control a recording (`startCloudRecording()`, `pauseCloudRecording()`, `resumeCloudRecording()` and `stopCloudRecording()`) belong on the host's or manager's screen. A regular participant's part is to answer an individual recording request, with `acceptIndividualRecording()` or `declineIndividualRecording()`.

The guide's example React component follows this split. It renders recording buttons only under the condition `isHost && canRecord`, while its consent dialog has no host check. Lena replies that the learner should ask the host to record.